**Q: How can my page tell when an embedded Zoom meeting drops its connection or someone joins? I'm using the embeddable version of the web Meeting SDK.**

The embeddable version is Component View, and it uses `client.on(event, handler)` to subscribe and `client.off(event, handler)` to unsubscribe. For connection state, listen to 'connection-change', whose `payload.state` is 'Connecting', 'Connected', 'Reconnecting' or 'Closed'. For arrivals, listen to 'user-added'.

```javascript
client.on('connection-change', (payload) => {
  console.log('Connection:', payload.state);
});

client.on('user-added', (payload) => {
  console.log('Users added:', payload);
});

// Unsubscribe
client.off('connection-change', handler);
```

The zoom-meeting-sdk-web skill in the partner-built Zoom plugin lists four more Component View events for the Zoom Meeting SDK for Web: 'user-removed', 'user-updated', 'active-speaker' and 'video-active-change'.